# Timeline: how date windows work in TRES fallback matching

The `tres-invoice-bill-matching` skill, from the TRES Finance plugin for Claude Code, runs a fallback search whenever there are zero invoice suggestions, and always for bills. That search assumes one order of events: the invoice or bill is issued first, and the on-chain payment comes at the same time or later.

**Up to 60 days before a known payment.** When the user starts from a transaction hash, Claude looks backward. It queries `erpInvoices` for an inflow or `erpBills` for an outflow with `dateCreated_Range = [tx.timestamp − 60d, tx.timestamp]` and an amount within ±20% of the sub-transaction's fiat value. Future-dated documents are ignored. Within that range, Claude ranks candidates client-side by amount proximity, then date proximity, then name hits in the `freeText` output. On the date criterion, the most recent document before the transaction is preferred.

**The creation date of a known document.** When the user starts from an invoice or bill, Claude first asks roughly when it was paid and mentions that a transaction hash is the fastest route.

**Up to 60 days after the document.** If the user can't give a specific date, the window defaults to `[dateCreated, dateCreated + 60 days]`. According to the skill, payment usually follows within days.

The forward search also narrows the `transaction` query by value. Its `children_FiatValue_Between` filter is a string of two numbers separated by a comma, set around `origAmount`: `"0.4,0.6"` covers a $0.50 bill at ±20%. The extra filter `children_Amount_Between` is reserved for cases where the fiat price is untrustworthy, such as pre-priced historical assets.